**If my self-hosted sandbox's copy of a memory and the store's copy disagree, which one wins? I'd been treating the directory as live.**

The store wins. On a `self_hosted` Claude Managed Agents environment, a memory store (public beta) is a synced local copy, unlike the live mount that cloud sandboxes get. The SDK worker, `EnvironmentWorker`, downloads each attached store to `/mnt/memory/<store-name>/` and reconciles that directory with the store on an interval.

Two consequences follow. A write from one session becomes visible to other sessions only after sync, so they won't see it immediately. And when the local copy conflicts with the store, the conflict resolves in the store's favor.